Grouping a session's threads by the workflow run that spawned them takes a single field in Claude Managed Agents (beta), where a run executes a program the agent wrote to run many agents. Threads with the same run ID belong together. Threads outside any run have no ID there: `null` in JSON, `None` in the Python SDK and `""` in the Go SDK. You can sort threads as they appear, since the `session.thread_created` event carries the same value as the thread it announces. The field is `workflow_run_id`.